**Q: First time using Terraform with Claude Managed Agents on Amazon Bedrock. Could someone show me a complete provider block and say what's optional?**

Here is a full block for the Anthropic Terraform provider:

```hcl
provider "anthropic" {
  platform       = "bedrock"
  aws_region     = "us-east-1"
  aws_account_id = "123456789012"
  workspace_id   = "proj_01AbCdEf23GhIj"
}
```

The first three arguments are mandatory: `platform = "bedrock"`, `aws_region` and `aws_account_id`. For `aws_region`, choose one of the AWS regions where Claude Managed Agents is available. Only `workspace_id` can be dropped. It names the Amazon Bedrock project, and without it the provider uses `default`. Your AWS account also has to be set up for Claude Managed Agents.